**Two Claude organizations, one reporting pipeline**

*Our backend team works on the Claude Platform and everyone else is on Claude Enterprise. Do we have to choose a single analytics API for the company?*

You don't have to choose. A company that uses both products can provision both keys and call each API for its own data. Use a Console Admin API key with the Claude Code Analytics API for the Claude Platform side, and an Analytics API key from claude.ai with the Claude Enterprise Analytics API for the Enterprise side. Build them as two integrations. Both are listed under the Admin API reference, which makes them look related, but they are separate APIs with different key types.